Seven calendar days is all the time a team has to spot a Safety Case from Anthropic, look into it, and reply. An organization can have its own software handle discovery and delivery: finding each new case, pulling up the messages that were flagged, and submitting what the team decides to say. The HTTP interface for this work on Claude Platform is the Safety Cases API, which is in beta and sits within the Compliance API.